**Briefing: what the telemetry destination data source shows and what it withholds**

The Anthropic Terraform provider's `anthropic_beta_telemetry_destination` data source describes an OpenTelemetry destination, an OTLP/HTTP endpoint to which the API delivers spans. Some of its details are returned verbatim, some only in part, and some never.

**Returned verbatim.** `endpoint_url` gives the base URL of the endpoint exactly as registered. The per-signal path is not part of it: the API appends a path such as `/v1/traces` when it delivers, unless `traces.endpoint_url` is set.

**Returned in part.** Request headers registered on the destination appear through `header_names`, which carries their names alone. The values are write-only, and no read returns them.

**Summarized.** A failed delivery is reported in `delivery_health.traces.last_error` as a descriptive message. Examples include:

- `temporary DNS failure`
- `TLS failure`
- `timeout`
- `connection failure`
- `invalid address`
- `HTTP error (status 503)`
- `redirect (status 301)`

One of these messages has two meanings. `invalid address` appears when the hostname doesn't exist and also when the address isn't publicly routable, so the message alone does not tell the two apart.

**Never present in the error.** Four kinds of information stay out of `last_error`: the endpoint's response body, a header value, a network address, and TLS details. A reader who sees `TLS failure` learns the category of the problem without its particulars, and `HTTP error (status 503)` gives the status code without whatever body the endpoint sent back. Header values are thus absent from both `header_names` and the error text.